**Briefing: Releases, Upgrades and Teardown for Zoom Contact Center on Android**

**Document.** The guidance below comes from the Contact Center Android 5-Minute Preflight Runbook. It lives at `skills/contact-center/android/RUNBOOK.md` inside `partner-built/zoom-plugin` in Anthropic's knowledge-work-plugins GitHub repository, and it is intended for use ahead of deep debugging. Teams should treat it as a recommended operational convention. It is not a required skill file, and `SKILL.md` is the skill's entrypoint.

**Before a release.** Zoom SDK/API names can drift by version, the runbook warns. Current names should be validated against the docs or raw docs. The runbook lists these official pages:

- https://developers.zoom.us/docs/contact-center/android/
- https://marketplacefront.zoom.us/sdk/contact/android/index.html

It also lists two raw-docs folders in the repository: `raw-docs/developers.zoom.us/docs/contact-center/android/` and `raw-docs/marketplacefront.zoom.us/sdk/contact/android/`.

**Before an upgrade.** Release notes should be read again for methods that have been renamed or deprecated.

**At cleanup.** The integration should end the channel session and release service resources cleanly. Although the runbook is written for Android, its cleanup check includes one line for the other mobile platform: iOS integrations should forward app lifecycle callbacks.

**If rejoin or resume breaks.** Lifecycle callbacks come up again in the runbook's fast decision tree, its list of symptoms and likely causes. A failing rejoin or resume points to a mismatch in the lifecycle callbacks or in the deep-link/scheme configuration, so both should be examined.